**`ge` and `le` on an MCP tool input**

In the MCP Python SDK, `ge` sets a minimum and `le` sets a maximum for a tool input. Both go in the same Pydantic `Field` as the input's description. For an hour on a 24-hour clock, the limits are 0 and 23. Claude then sees them in the tool definition, and the SDK rejects any value outside them.

```python
from typing import Annotated
from pydantic import Field

@mcp.tool()
async def find_available_rooms(
    day: date,
    hour: Annotated[
        int,
        Field(ge=0, le=23, description="Start hour on a 24-hour clock (2 p.m. is 14)."),
    ],
    people: int = 1,
) -> dict[str, Any]:
    ...
```